The `alert-investigation` skill is part of the LaunchDarkly plugin for Claude. It investigates an observability alert that is firing or has recently fired. The skill finds the firing and replays the value that the alert evaluated, and it decides whether the alert is chronic noise or a new problem.